Mei is about to merge an incompatible change into her in-progress Model Context Protocol (MCP) add-on. Her plan for catching outdated peers is to let requests fail and read the errors.

SEP-3392 (Extension Lifecycle, created 2026-09-25) provides a direct signal. An Experimental or Beta extension that makes a breaking change SHOULD add or increment a `revision` string in its settings object so that peers can detect a mismatch. This matters because the extension identifier stays the same across breaking changes in those stages.

If this is her first breaking change, Mei adds `revision`; for later ones she increments it. Older peers that send no such value remain identifiable, since an absent `revision` means the initial revision. On the receiving side, a peer that gets a `revision` it does not know SHOULD NOT enable the extension.